**Q: Claude Code rejects my subscription login with the text below. I figure there's an env var or a flag that overrides it. Which one?**

```text
Your organization has disabled Claude subscription access for Claude Code · Use an Anthropic API key instead, or ask your admin to enable access
```

There is no such override. This error tells you that the API isn't accepting subscription logins for your Claude organization, and nothing on your machine can reverse that: local settings, environment variables, and CLI flags are all unable to turn subscription access back on. The message lists the two real paths. You can authenticate with a Console API key in place of your subscription, or your admin can enable Claude Code access for the organization.